To confirm that a change to @Claude's configuration actually took effect inside the container, a user can run the `debug-plugins` skill, and the thread used for it should be a new Slack thread. Claude can offer this suggestion once it has finished explaining the configuration, according to `config-guide`, the reference skill that ships beside `debug-plugins` in the claude-tag-troubleshoot plugin.